**Reconnecting Claude Code to a Cloud gateway**

To restore an expired Cloud gateway session in Claude Code, run `/login`. The prompt to do so reads `Cloud gateway session expired — run /login to reconnect.` A gateway may also turn down a request or stop honoring a session, which Claude Code reports as `Gateway refused the request` or `Cloud gateway <url> no longer accepts this session`. All three wordings belong to the authentication category of Claude Code errors.